**No action card after asking for a message, event or timer on Android**

A person chats with Claude on an Android phone, expecting a tappable card that opens the messaging, calendar or Clock app, and Claude never suggests one. Wording may be the issue, so an explicit request such as "Draft a message to my study group about canceling tonight's session" is worth trying. The other two remedies concern the app itself: updating to the newest release and restarting it before another attempt. These are the standard steps when Claude for Android isn't offering to use device apps.